When the assistant for her company's HR handbook gives a wrong answer, Priya cannot tell whether the search fetched the wrong passages or the answer was written badly from good ones. A single pass-or-fail score hides the cause.

The Claude Cookbook's retrieval augmented generation (RAG) guide of July 2024 measures the two stages independently, with two Python functions:

```python
avg_precision, avg_recall, avg_mrr, f1, precisions, recalls, mrrs = evaluate_retrieval(
    retrieve_advanced, eval_data, level_three_db
)
e2e_accuracy, e2e_results = evaluate_end_to_end(answer_query_advanced, level_two_db, eval_data)
```

`evaluate_retrieval` scores the search step. It returns average precision, average recall, average MRR (mean reciprocal rank) and F1, followed by per-question lists of precisions, recalls and MRRs. `evaluate_end_to_end` scores the final answers and returns an overall accuracy plus per-question results. Running the evaluations in full takes a while and may hit rate limits depending on usage tier, so Priya can skip the full end-to-end run to conserve tokens.